Tender responses for construction bids can run very long, and a bid-writing tool on Microsoft Foundry (hosted on Azure) keeps delivering them half finished. Its developer hopes to use Claude Opus 5.6 or a Claude Fable model and have Claude carry on from the cut.

Carrying on is what Resumable Messages do: the API can pause the turn and return a resumption token, and a second request continues it. On Microsoft Foundry (hosted on Azure), the beta covers the Messages API with seven models: Claude Haiku 5.5, Claude Sonnet 5, Claude Sonnet 5.5, Claude Sonnet 5.6, Claude Opus 4.8, Claude Opus 5 and Claude Opus 5.5.

Claude Opus 5.6 is absent from that list, as are all Claude Fable and Claude Mythos models. The developer picks a listed model instead, such as Claude Opus 5.5, and sends the beta header value `resumption-2026-10-08`.